# Troubleshooting: Claude Code can't replace your marketplace with the organization's

A marketplace is a catalog that Claude Code installs plugins from. An organization can declare one in managed settings, and Claude Code can then replace a marketplace you registered from another source with the declared one. Two messages mean that replacement hasn't happened.

**The declared source is unreachable**

`Marketplace "<name>", which managed settings declare, stands from another source and cannot be taken back while its declared source is unreachable`

Claude Code couldn't reach the source your organization declares, so it left your marketplace in place. Restore your access to that source, then start a new interactive session. Your administrator can tell you what the declared source is if you don't know.

**The installed-plugins list is unreadable**

`The list of installed plugins (installed_plugins.json) could not be read, so marketplace "<name>", which managed settings declare, cannot be taken back from another source`

Claude Code reads `installed_plugins.json` before making the replacement, and the read failed. Begin in your shell:

```shell
claude plugin list
```

If the output reports a record that this version of Claude Code can't read, apply the fix for that message. Otherwise, make `~/.claude/plugins/installed_plugins.json` readable again, for example by correcting its JSON or restoring it from a backup of your own. Whichever fix applies, start a new interactive session afterward so Claude Code can replace the marketplace.

**If you want a different source**

Adding a marketplace from a source that differs from its `extraKnownMarketplaces` settings entry requires editing or removing that entry and then adding the marketplace again. When managed settings hold the declaration, ask your administrator.